**A build server with no browser, and a login that won't stick**

Lena needs Claude Code in a CI pipeline, where nobody can click through a browser sign-in. The fit is `CLAUDE_CODE_OAUTH_TOKEN`, an environment variable holding a long-lived OAuth token meant for pipelines and scripts without browser login. She generates the token with this command and sets the variable in the pipeline:

```bash
claude setup-token
```

While testing, she also added the variable to her shell profile. Later she runs `/login` with another account, and the current session switches to the new login, but the next session uses the token again. `CLAUDE_CODE_OAUTH_TOKEN` ranks above subscription credentials from `/login`. To keep the new login in new sessions, she removes the variable from her shell profile and from settings files that can set it, such as her user settings.